# Review: a draft runbook for Claude Desktop SSH hosts

The draft covers two startup failures in Claude Desktop SSH remote sessions by copying what the error details suggest.

```bash
# Card mentions the settings file: fix ownership
chown root /etc/claude-desktop-ssh/settings.json
chmod 0644 /etc/claude-desktop-ssh/settings.json
chown -R root /etc

# "A required sandbox isn't available": follow the hint
# Set sandbox.failIfUnavailable=false to allow unsandboxed execution
```

**The `chown` and `chmod` on `settings.json`: remove them.** This step targets the card `Couldn't start Claude Code on <host>` that asks the IT team to fix the settings file. The remote server (Claude's SSH helper on the host) does refuse to start new engines, meaning Claude Code processes, until that file and its parent folders meet the conditions for setting the host's time limit. Changing the existing file's owner or mode is still wrong, even when the details propose it, because an account holding the file open can still write to it.

**`chown -R root /etc`: remove it.** When the details mention the owner or mode of `/` or `/etc`, the first step is a question: did an account other than root own that folder, or could one write to it? A yes means that the host is treated as compromised and the repair stops. With a no, fix that single folder with no `-R`, and leave the other folders named in the details untouched.

**The sandbox hint: don't follow it.** Setting `sandbox.failIfUnavailable=false` disables the sandbox requirement. The runbook should instead record where the requirement originates: `sshHostSandboxUnavailable` set to `refuse` in the organization's configuration, or `sandbox.failIfUnavailable`. The latter may be found in the host's Claude Code settings, in server-managed settings, in a gateway's `code` settings, or in a policy helper's output.